**Surely losing a few correct answers is just the price of optimizing Claude API spend?**

That isn't how to score it. A cost change that saves money and gives back accuracy does not count as an optimization. Revert it and write down why, including what it saved and what it lost on the eval.

The unit to optimize is cost per completed task, not cost per token. A cheaper configuration that fails still bills its tokens, then the retry, then whatever the failure costs downstream. Before reverting, make sure the accuracy loss is real: repeat the trials until the difference clears the noise, since one flipped case is not enough evidence either way.